**`CLAUDE_CODE_AUTO_MODE_MODEL` in managed settings**

`CLAUDE_CODE_AUTO_MODE_MODEL` became supported in Claude Code's managed settings with version 2.1.323, released November 12, 2026. The support covered Claude Desktop sessions that run on third-party providers. It came with a condition: the value in managed settings takes effect only once Claude Desktop includes that Claude Code version.